**Cheat sheet, please: once a Claude Managed Agents environment exists, which Ruby SDK methods read or retire it, and what do they take?**

The `client.beta.environments` namespace has two calls for reading and two for retiring. Only `list` works with no arguments; the other three take the environment ID, a string that starts with `env_`.

```ruby
environments = client.beta.environments.list
env = client.beta.environments.retrieve(environment.id)
client.beta.environments.archive(environment.id)
client.beta.environments.delete(environment.id)
```

Use `list` to see your environments and `retrieve` to fetch a specific one. `archive` turns an environment read-only while its existing sessions continue, and `delete` is permitted only if no sessions reference the environment.